**Ramp and Claude Code: anything on documentation?**

Yes. Ramp, the financial operations platform, uses Claude Code to generate documentation automatically across its codebase. Anthropic's customer story calls the result comprehensive and says it improves Ramp's documentation process by supplying consistent, contextual information. That information is described as useful for current development as well as future development. Documentation is one of five engineering uses of Claude Code that the story lists for Ramp. The other four are test automation, parallel development workflows, AI-powered incident response and ticket-to-code automation.